**Q: My Claude app's eval score was flat two rounds in a row. That's a plateau, so I stop?**

Two flat rounds are too few to call it. The "until plateau" rule for an eval hill-climb, as used in `/claude-api hillclimb`, ends the loop when the target metric improves by less than delta for K consecutive rounds. Delta is the improvement threshold that you set, and K should be at least 3. With two flat rounds behind you, run at least one more.

The rule has a second trigger: the loop also ends when a guardrail metric regresses outside noise. Guardrails are the other recorded metrics, which must not get worse while you move the target. After either trigger, the loop reports its results.